**Surely the summary block remembers the effort setting my mid-chat system message chose?**

The block doesn't carry it over. A `role: "system"` message can set a per-message effort level, but when on-demand compaction (beta, `compact-2026-09-04`) summarizes that message and the `compaction` block takes its place, the level is gone.

What applies next depends on your request. If you set a top-level `output_config.effort`, turns run at that value. If you don't, they run at the model's default. That fallback lasts until a later message sets a level. To get your earlier level back, state it again in a `role: "system"` message placed right after the next new `user` turn, and keep that message in your history.